**We're moving an ECS task to federated auth. How should the Anthropic Python client be built?**

*I have a working helper, `get_sts_web_identity_token()`, that returns the AWS STS token as a `str`. What do I plug it into?*

Import `WorkloadIdentityCredentials` from `anthropic` and pass an instance as `credentials`. This class handles Workload Identity Federation for the Claude API:

```python
import os

import anthropic
from anthropic import WorkloadIdentityCredentials

client = anthropic.Anthropic(
    credentials=WorkloadIdentityCredentials(
        identity_token_provider=get_sts_web_identity_token,
        federation_rule_id=os.environ["ANTHROPIC_FEDERATION_RULE_ID"],
        organization_id=os.environ["ANTHROPIC_ORGANIZATION_ID"],
        service_account_id=os.environ["ANTHROPIC_SERVICE_ACCOUNT_ID"],
        workspace_id=os.environ.get("ANTHROPIC_WORKSPACE_ID"),
    ),
)
```

Notice that your helper appears without parentheses. `identity_token_provider` receives the function itself, which lets the SDK call STS again on each refresh. The other four arguments are the IDs of your federation rule, organization, service account and workspace.